**System card for Claude Opus 5.5: contents and address**

Hosted on Anthropic's main website at https://www.anthropic.com/claude-opus-5-5-system-card, the system card for Claude Opus 5.5 records two kinds of material about the model. One is the set of safety evaluations for Claude Opus 5.5, and the other is the deployment decisions made for it. The card concerns Claude Opus 5.5 (`claude-opus-5-5` on the Claude API), the legacy Opus model that preceded the current Claude Opus 5.6.